A solo founder sells a research service through a Model Context Protocol (MCP) server and wants users to subscribe without leaving their workflow. Her first sketch has the server ask for card details in a form that the MCP client displays.

Collecting data through the client in that way is in-band, and MCP proposal SEP-1036 (2025-07-22) rules it out for this purpose. Financial transactions require PCI compliance and secure payment processing, which in-band data collection cannot achieve. The proposal lists payment and subscription flows among the reasons for URL mode elicitation, an out-of-band mode in which the server directs the user to an external URL. Her server should send `elicitation/create` with `mode: "url"`, so the user pays on a trusted page in their browser and the card details bypass the MCP client. SEP-1036 is a Final record, and the current MCP specification is authoritative.